"What if the credit token is bad?" asks a reviewer reading a pull request for a wildlife-rescue hotline's triage assistant. The author had drafted a wrapper to catch token failures and resend declined Claude requests a second time.

The assistant uses the client-side refusal fallback middleware, a beta SDK feature that retries a response with `stop_reason: "refusal"` on a backup model. With the `fallback-credit-2026-07-01` beta, which the middleware sends by default, a refusal can carry a fallback credit token, and the middleware includes that token in the retry.

It sends the token with `mode: "best_effort"`. Under that mode, a token that fails doesn't fail the retry, so the backup model can still answer the caller's question. The wrapper for token failures is unnecessary. A retry can still return an error for other reasons, such as an unsupported effort level or `speed` on the fallback model.